A school timetable generator publishes whatever valid JSON comes back from Claude. Once in a while, teachers see a half-empty timetable, because the room-allocation solver hadn't finished when the response arrived.

The app combines structured outputs with async tools on the Claude Messages API, and the combination is supported. The solver call is first answered with a `tool_result` whose `status` is `"running"`. Claude can end its turn while that call is still running, so a JSON response isn't always the final answer.

There are two fixes. Give the schema a field that says whether the work has finished, and publish only when it reports completion. Or check the application's own list of running calls before treating the response as final. The API doesn't report which calls are running, so the app tracks them. When the solver finishes, send its result in a new `user` message.